The vendor-ai-review skill in Anthropic's claude-for-legal repository sets three questions for a stacked vendor, meaning one that deploys or resells another company's model. Claude identifies (a) whose terms govern training on inputs, retention and safety, (b) who is contractually liable for model behavior, and (c) whether each upstream commitment, such as "no training on inputs", is flowed down to the customer or remains only between the vendor and the upstream provider. Claude also flags any clause in which one party disclaims responsibility for the other and checks whether the counter-party's contract closes the gap.